**`explicit_url` JWKS mode**

`explicit_url` is a `jwks.type` for a Workload Identity Federation issuer on Claude Platform, written as:

```json
{ "type": "explicit_url", "url": "https://..." }
```

Anthropic fetches the JWKS, the public keys that verify JWT signatures, straight from `url`. It never connects to `issuer_url`, which serves only as a string to compare with the JWT's `iss` claim. Choose this mode when the identity provider has no discovery document, or when discovery is internal-only but the JWKS is publicly reachable.